Your client's MCP configuration, where the Model Context Protocol (MCP) servers you run are set up, is the first place to act on local server security. If you take only one step, open that configuration and remove the servers you no longer use. For each server that remains, confirm that you know where it comes from and that its version is pinned. The other defenses for local servers build on knowing what you are actually running.